`go get github.com/anthropics/anthropic-sdk-go/v2` adds the Anthropic SDK to a Go project, with `/v2` at the end of the path. The C# equivalent installs a package named `Anthropic`, and Rust takes two `cargo` commands, one for `anthropic` and one for `tokio` with two features turned on. These are the install steps for starting on Claude Managed Agents (beta) in those languages.

```bash
# Go
go get github.com/anthropics/anthropic-sdk-go/v2
# C#
dotnet add package Anthropic
# Rust
cargo add anthropic
cargo add tokio --features macros,rt-multi-thread
```